A farm-supply cooperative's member app uses Claude for six jobs: seed recommendations, delivery rescheduling, equipment troubleshooting, invoice questions, spray-timing advice and newsletter drafts. Only the troubleshooting prompt is being rewritten this month, but the developer has sketched one large test harness that would roll all six jobs into a single score.

What the developer needs is an eval of the troubleshooting flow alone. An eval for a Claude-powered application consists of a set of input examples, a way to run the app on each input, and a way to grade each output, and its scope should be one flow. The "grand unified eval" that spans every flow is a known failure mode. Six flows call for six separate evals, and only the one needed now gets built. The developer collects troubleshooting inputs, runs them through the troubleshooting entry point, settles a grading method for those answers, and stops there.